Anthropic's case study on Carta Healthcare puts numbers on manual clinical data abstraction, the search of medical records for answers that clinical registries need. It says trained abstractors spend one hour per case on average, combing through clinical notes and documents for details buried in the electronic medical record. Complex cases can stretch to five or six hours. A single health system, it adds, might need to abstract more than 22,000 surgical cases per year, spending over 11,000 hours of labor annually.